Hana does the office work for her family's catering business. Looking through the saved business profile, she sees a short value beside Output preference and wonders which entries are valid there. The brand-style skill in Anthropic's Small Business plugin, which records how an owner wants deliverables to arrive, tells Claude to store the answer verbatim as one of six values:

```
visual artifacts
docx
md
notion
canva
best for skill
```

Each matches one choice offered to the owner. `visual artifacts` means styled pages viewed in place and is the default. `docx` means Word files and `md` means Markdown files, both for download. `notion` and `canva` mean Notion pages and Canva Docs. `best for skill` means each skill picks what fits its job. An owner who chooses Word docs therefore has `docx` saved.